# Writing the page-loading method in Python

A beekeeping supplier wants Claude to open competitors' catalog pages and step back and forth between them. The developer's browser wrapper, `backend`, already loads pages and exposes the address, status and title, and he needs to connect it to Claude.

With the browser toolset in Anthropic's Python SDK (beta, also in TypeScript), he subclasses `BetaAbstractBrowserToolset20260801` and implements the `navigate` member. It passes the requested address and tab to the wrapper, then returns a `BetaBrowserNavigateResult`:

```python
def navigate(
    self, context: BetaToolsetCallContext, input: BetaBrowserNavigateInput
) -> BetaBrowserNavigateResult:
    page = self.backend.goto(input.url, input.tab_id)
    return BetaBrowserNavigateResult(
        url=page.url, status=page.status, title=page.title
    )
```

The wrapper's `goto` has to handle four kinds of `input.url`: `"back"`, `"forward"`, `"reload"`, or a URL that the URL policy allowed. That policy is the check you configure for `navigate`. Without one, the SDK checks no URL.